**Applying several skills to one request in Claude Code**

When a single request should draw on more than one skill (a prompt that Claude Code hands to Claude), separate messages are unnecessary. At the terminal prompt, list the skill names one after another at the start of the message and write the request after them, as in `/skill-a /skill-b do XYZ`. Every listed skill is loaded, and the text at the end goes to each one as arguments. This is called chaining skills, and it works for up to six skills.